In many organizations, Anthropic wrote on October 28, 2026, members have already identified unique work that Claude can unlock, and the next step is to bring that work to every team. Claude Enterprise offers three features for that step. Seeing what the work is and where it happens is the job of smart reports, gathering members' feedback falls to in-app surveys, and giving admins a single shared budget for each team is what pooled group budgets do.